tl;dv, a meeting intelligence platform, saw three business results after integrating Claude, according to the Claude customer case study about the company. New customer sign-ups grew 300%, revenue increased 500%, and monthly customer churn, the rate at which customers leave, decreased by 20-30%. The case study presents these figures as a reflection of the greater value that users were getting from the tl;dv platform.